When an MCP (Model Context Protocol) tool returns audio or another kind of content that cannot be passed to Claude, silently discarding it would hide from the model that the tool produced anything. The client in the Python "Build an MCP client" tutorial, which uses MCP Python SDK 2.4.0 or higher, forwards text, supported images and text resources, and swaps everything else for a short text block naming the MCP block's type. That stand-in is the unsupported result type placeholder:

```python
{"type": "text", "text": f"[unsupported result type: {block.type}]"}
```